**Amazon Selling Partner: An Overview**

Amazon Selling Partner is a plugin on the Claude marketplace. Its job is to connect a seller's Amazon Seller Central account to Claude, and it is currently in beta.

The plugin's marketplace listing describes a conversational way of working. A seller can ask Claude about sales, about inventory and about how product listings are performing. According to the listing, the recommendations that come back are "grounded in your own data, not generic advice." The listing also says that the seller reviews and approves every action, and does so without switching back to Seller Central.

Two kinds of component appear on the marketplace listing. The first kind is the skill, a named capability that covers one area of seller work. Six skills are shown:

- `fba-inbound-management`
- `finance-month-end-closer`
- `invite-secondary-users`
- `listing-buyability`
- `listing-compliance`
- `listing-issues`

Half of these names begin with `listing-` and deal with product listings. The other three concern inbound inventory, monthly finances and inviting other users on the account.

The second kind is the slash command, a command whose name begins with a forward slash. Amazon Selling Partner includes three of them, and each carries the prefix `sp-`:

- `/sp-fix-listing`
- `/sp-sales-drop`
- `/sp-stockout-check`

Taken together, the commands line up with the three subjects that sellers can ask about: one addresses listings, one addresses sales and one addresses inventory.